**Can I just concatenate the deltas from a Bedrock session stream and store that as the agent's message? And how do I know when a preview is finished?**

Don't store the concatenation as your record. In Managed Agents on Amazon Bedrock (beta Claude API), the streaming deltas requested with the `event_deltas[]` query parameter on the session event stream are best-effort previews. The final event, when it is produced, carries the complete content, so replace the previewed text with it.

A preview can also end with no final event. If the model request stops early because of an error or an interrupt, none is produced, and the request's terminal `span.model_request_end` event closes the preview instead. Handle both endings, or your interface could wait on an event that never arrives.